**Tuning speed when a task delegates to subagents**

A Claude API task that hands work to subagents has two sets of settings to tune for latency: the main model's and the subagents'. The model and effort chosen for the subagents get their own sweep on the eval, done as it is for the main model. Whether a candidate is affordable is judged on the entire configuration against the per-task cost limit. A measured latency search calls these subagent settings a separate axis.